Getting started with Claude Cowork, the product in which a user hands complete tasks to Claude, involves three basics. The first is setup, which covers folder access and connectors so that Claude can work with the user's files and connected tools. The second is delegating a first task. The third is reviewing the plan that Claude has for the task before Claude makes changes on the user's machine.